**Local execution that can still send data out**

A plugin hook that posts to a URL executes wherever the member's session is running, possibly on the member's personal machine, and yet it transmits data to another place. Other plugin elements of the same class also act at the session's location, and some share that ability to send data outward. The Plugins API for Claude Enterprise organizations treats these elements as conditions for `reach: privileged`, so that value does not mean a version's data stays on the machine.